**When to use a chaining workflow**

A chaining workflow splits a large task into smaller, sequential requests to Claude. For applications built on the Claude API, it is particularly useful in four situations:

- The task is complex and has multiple requirements.
- Claude consistently ignores some constraints in long prompts.
- Outputs need to be processed or validated between steps.
- Each interaction with Claude should stay focused and manageable.